**Q: Madrid and EUIPO marks are both on ten-year cycles in the ip-legal portfolio skill, if I remember right?**

They are. The portfolio skill in Anthropic's claude-for-legal ip-legal plugin gives Madrid International trademark registrations a 10-year term, renewable at WIPO. It cautions that individual designated countries may have their own local use or declaration requirements, and it cites US §71 as an example. For EUIPO trademarks, the skill lists a 10-year renewal with a 6-month grace period that carries a surcharge.

These rules reflect public requirements as of the skill's build date, so it directs users to confirm computed deadlines against WIPO Madrid Monitor or EUIPO eSearch before acting.